Halfway through a long grant application with Claude, Siobhan decides she wants it to check with her more often. She wonders if she has to start over, and whether tomorrow's work will forget her choice.

Starting over isn't needed. In unified Claude, where chat and Claude Cowork share a conversation, the **Permission mode** setting can be changed at any time, and it applies to the whole conversation. On web or desktop she clicks **Manual** or **Auto** at the bottom of the message box and picks **Manual**, so Claude asks before using new tools or opening new sites.

If Manual was her last choice in a given browser or app, new conversations there keep starting in Manual. Someone who has never chosen a mode starts in the default. That default can be Auto on Pro, Max, Ultra, and Team plans, and it is Manual on Enterprise, except in the Cowork side panel in Chrome.